**Q: Worst case, what happens if we skip user profiles and a single user of our Claude-based chatbot gets us flagged?**

Your entire organization can be restricted or banned. Anthropic ties each Claude API request to your organization, and requests from your end customers (the customers using Claude through your product or platform) arrive under it as well. Without user profiles, one end customer's usage can therefore lead to a restriction or ban that covers the whole organization. User profiles are the Claude API feature that addresses this. With a profile for each end customer and its ID on every request made for them, a restriction or ban can apply to that one profile instead.